`User-Agent` is the header through which an integration names itself when calling Claude Platform's Usage and Cost API, the legacy API for usage and cost reports in Claude Console organizations. Its value holds the app's name, its version and its URL:

```text
User-Agent: YourApp/1.0.0 (https://yourapp.com)
```

Integration builders should set it so that Anthropic can understand usage patterns.